**Four mistakes to avoid when sending files inline for Claude API citations**

The citations feature of the Claude Messages API ties statements in an answer to passages in `document` blocks that you supply. These four errors concern what goes into such a block.

**1. Passing a PDF's raw bytes as `data`.** An inline PDF is sent as a base64 string. In Python, read the bytes, encode them, and call `.decode()` to get a string:

```python
import base64
import pathlib

pdf_base64 = base64.standard_b64encode(
    pathlib.Path("/path/to/document.pdf").read_bytes()
).decode()

source = {"type": "base64", "media_type": "application/pdf", "data": pdf_base64}
```

**2. Copying the wrong media type.** Each inline source has its own pairing of `type` and `media_type`. The `base64` source above goes with `application/pdf`. Plain text is written directly into `data` under a different pair:

```python
source = {"type": "text", "media_type": "text/plain", "data": "Returns close after 30 days."}
```

**3. Treating a Word or Excel file like a PDF.** The `document` block doesn't support every file type, and .docx and .xlsx are two examples that it doesn't take. Convert such a file to plain text first, then include the resulting text directly in the message content.

**4. Expecting citations from a scan.** A PDF can be encoded perfectly and still offer nothing to cite. Claude, whether `claude-opus-5-6` or another model that supports citations, can't cite images. When a PDF is a scan of a paper document and has no extractable text, there is no passage for a citation to reference. The PDF document type is intended for files that contain text, so find out whether a file has extractable text before you rely on it as a cited source.